**Q: When did AT&T actually pull the lead cables out of Lake Tahoe, and how long did it take?**

AT&T finished the job in November 2024, and the physical removal of over six miles of lead cable took less than two weeks. Anthropic's case study on the Tahoe Lead Removal Project gives the timeline this way: in September 2024, just days after receiving their first regulatory authorization, AT&T announced plans to proceed with removal, and it completed the work two months later. The case study describes this as the end of a 70-year environmental issue.